`./scripts/test` is the script that runs the tests in the GitHub repository anthropics/anthropic-sdk-csharp, home of the Anthropic SDK for C#, the library that provides access to the Claude API from C# applications. The repository's CONTRIBUTING.md lists it as the only command under the heading "Running tests" and shows it with no arguments:

```sh
$ ./scripts/test
```